In batch content moderation, `max_tokens` might need a higher value in the Claude API call, because a reply about several user messages can be longer than a reply about one. Anthropic's Python batch example, where `assessment_prompt` holds all the messages, sets it to 2048:

```python
response = client.messages.create(
    model="claude-haiku-4-5-20251001",
    max_tokens=2048,  # Increased token limit to handle batches
    messages=[{"role": "user", "content": assessment_prompt}],
)
```

The maximum number of tokens that the chosen model can output appears in the "All models" table of Anthropic's documentation.